OpenTelemetry tracing in the Anthropic Python SDK depends on a tracer provider registered by your application. Once an OpenTelemetry tracer provider is registered, the SDK emits a span, a trace record of one operation, for each request that it sends. You can then send those spans to your observability platform.